While a colleague is on leave, a deputy general counsel must cover a dispute she has never touched. She wants the story, the team's thinking and what has happened so far, in a form a person can read.

In the Litigation Counsel Plugin (`litigation-legal`, part of the anthropics/claude-for-legal GitHub repository), each matter has its own folder at `matters/[matter-slug]/`, named with the matter's short identifier. That folder is where humans read and edit, as opposed to the ledger `_log.yaml`, which holds one row per matter for skills to parse. It contains two files:

```
[matter-slug]/
├── matter.md
└── history.md
```

`matter.md` holds the narrative intake, the theory and the posture, so it tells her what the case is about and where the team stands. `history.md` is an append-only event log: new entries are added, and past entries are treated as record.